`inference.gateway.streaming` (`CMA_INFERENCE__GATEWAY__STREAMING`) decides whether a self-hosted Claude Managed Agents server sends its model gateway the streamed call of the configured request format. With streaming on, replies arrive as the model produces them. The default depends on `inference.gateway.format`: it is `true` for `anthropic-messages`, and `false` for `bedrock-invoke` and `vertex-raw-predict`. The setting has an effect only with `inference.provider: gateway`.